"This task used to take our team a week. Now one engineer completes it in half a day." That before-and-after statement is an example that Anthropic gives of a very simple way to express the return on agentic coding. Anthropic's view is that the simplest metric might also be the most compelling one, a point that closes Chapter 04, "Measuring ROI", of "Scaling agentic coding across your organization".